Greenhouse sensor logs feed an irrigation-planning agent that a farm cooperative runs on Claude Managed Agents with Claude Opus 4.5. On tangled multi-crop schedules, the developer wants to give the model a larger allowance of tokens for reasoning, and she goes looking for `budget_tokens`, the field that sizes that allowance on the Messages API.

She won't be able to adjust it. For Claude 4.5 models, Managed Agents uses extended thinking, the deprecated mode in which Claude thinks against a token budget. Managed Agents fixes that budget, and a developer can't raise or lower it. Agents have no `thinking` field where `budget_tokens` could go.

On every other model, Managed Agents uses adaptive thinking, where Claude determines whether and how much to think. The model therefore decides the mode: staying on Claude Opus 4.5 keeps the fixed budget, and an agent on a model outside the 4.5 generation thinks adaptively.